A travel-booking founder has kicked off her agent's first run and glances at the spec page in her browser, which still describes a plan. She wonders whether anything happens on her side until the run finishes.

Anthropic's launch-your-agent skill for Claude Code uses that time. While the v0 session (the first run on Claude Managed Agents) is going, Claude edits `agent-overview.html` in place and does not rewrite it. The status pill changes to live, the IDs of the created objects are dropped in as Console links, and a row is appended to the run log.

Claude also drafts NEXT-DIRECTIONS, the plan that slots everything outside v0 into later numbered versions. And if the interview planned a memory store, which lets the agent remember things between runs, Claude seeds it now. With no memory store planned, that part is skipped.